`proxy.golang.org` and `sum.golang.org` give reduced service in a Claude Managed Agents (beta) sandbox on `limited` networking for any Go module outside those they fully serve, which are most modules on well-known public hosts. Dependencies are affected too. For such a module, `proxy.golang.org` returns only versions it has already cached. `sum.golang.org` returns a 404 error, so Go can't add the module to `go.sum`. A version that is already in `go.sum` needs no checksum lookup.